**Letting Claude run code without hosting a sandbox**

*I'd love for Claude to crunch data and produce files, but I really don't want to build and maintain an execution environment. Any option?*

The code execution tool fits that need. It executes Python and Bash code inside a sandboxed container, and it is meant for analyzing data and generating files. Because it is a server tool in the Claude API, it runs on Anthropic's infrastructure and your application contains no handler code for it. Take care to distinguish it from the bash tool. That one is an Anthropic-schema client tool, where Anthropic publishes the schema but your own application has to run each shell command and return a `tool_result`.